An equity research associate has three sets of numbers for the same company: a data feed that her firm has connected, a spreadsheet of past results that she compiled herself, and whatever is online today. She wants to know which one Claude should lean on first when it values the company.

The `dcf-model` skill, part of the model-builder plugin in Anthropic's financial-services GitHub repository, builds discounted cash flow (DCF) valuations and gives Claude a priority order for data. First come MCP servers, if they are configured, which supply structured financial data from providers like Daloopa. Second is user-provided data, meaning historical financials from the user's own research. Third is web search or fetch, used for current prices, beta, debt and cash when needed. Her connected feed therefore ranks first, her spreadsheet second, and the web third.